**Missing-workspace error in Claude Code, but I'm authenticated to AWS**

*Claude Code on Claude Platform on AWS complains about a missing workspace. Doesn't it work out the workspace from my AWS login?*

It doesn't. AWS credentials don't imply a workspace, and each request to Claude Platform on AWS has to carry the workspace ID. This error most likely means `ANTHROPIC_AWS_WORKSPACE_ID` is empty or was never set.

Look up the ID in your Claude Platform on AWS setup, then export it before you launch Claude Code, replacing the sample value with yours:

```bash
export ANTHROPIC_AWS_WORKSPACE_ID=wrkspc_01ABCDEFGHIJKLMN
claude
```

Claude Code attaches the value to every request as the `anthropic-workspace-id` header. Use an ID from the AWS-linked Anthropic organization, not one from a pre-existing Claude Console account.